# Worked example: two compactions and a tool list change

An agent on the Claude API uses on-demand compaction (beta `compact-2026-09-04`), which summarizes history into a signed `compaction` block. It also sends the `inline-tools-2026-09-15` beta header, and earlier in the conversation it added one tool with `tool_addition` and withdrew another with `tool_removal`.

**First compaction.** The agent sends the messages of an earlier request with this field:

```json
"compaction": {"type": "summarize"}
```

It omits `context_management`, since that field may not share a request with `compaction`. Because the request carried `inline-tools-2026-09-15`, the returned block A includes `tool_changes`, the net result of the addition and the removal.

**Following turns.** Block A opens every later request, unmodified, with both beta headers. The tool changes carry over, and the agent re-declares none. Had block A lacked `tool_changes`, the agent would have needed to restate them.

**A new requirement.** The team must now replace the top-level `tools` array and reword `system`. Doing so while kept turns follow the block could invalidate their thinking. The agent therefore compacts the whole conversation, keeping no turns. This second compaction request starts with block A, still uses the old `system` and `tools`, and returns block B.

**After the second compaction.**

```text
assistant  block B
user       new turn
```

The next request introduces the new `system` and `tools`, and no thinking is lost. Block A is discarded: only the newest block is sent from here on, and a request holding both A and B would return a 400.